Suppose a Claude Managed Agents agent should be able to call your own test runner with a path to a test file. With the Python SDK, you describe that capability as a dictionary passed among the `tools` of `client.beta.agents.create`. The required argument `test_path` is defined in `input_schema`, and the tool's own `permission_policy` is a top-level key of the dictionary. Setting `type` to `custom` marks it as a custom tool.

```python
run_tests_tool = {
    "type": "custom",
    "name": "run_tests",
    "description": "Run the test suite",
    "input_schema": {
        "type": "object",
        "properties": {"test_path": {"type": "string", "description": "Path to test file"}},
        "required": ["test_path"],
    },
    "permission_policy": {"type": "auto"},
}

agent = client.beta.agents.create(
    name="Code Reviewer",
    model="claude-opus-5-6",
    tools=[run_tests_tool],
)
```